**Turning on file checks soon. Which upload outcomes get audited and which don't?**

File checks, a beta part of Claude Enterprise Inference hooks, send uploads to your AI security server for a verdict and reuse the Activity Feed records that requests get. Two outcomes are recorded: a denied file, and a file that proceeded because no verdict could be obtained (recorded, as for requests, with **Enforce verdicts** on and **Mode** set to **Allow the request**). The record states that it concerned a file and contains no other file data.

Three outcomes add nothing to the feed: a file refused for its size, a file refused with no verdict, and a file that proceeds because Anthropic can't read whether your organization may use Inference hooks.